An idea for a feature can become a written spec by reversing the usual roles, so that Claude Code asks the questions and you answer them. State what you want to build, list the areas to explore, and say where the result should be saved: `I want to build per-workspace rate limits. interview me about implementation, UX, edge cases, and tradeoffs until we have covered everything, then write the spec to SPEC.md`. The Claude Code prompt library calls this approach "Draft a spec by interview".